**How to hand Claude a task in Slack with Claude Tag**

Suppose a few teammates are discussing a launch checklist in a Slack thread, and one of them wants Claude to take on part of the work. Claude Tag, the Slack integration that runs Claude in a team's channels, is the product for this. The path from nothing to an assigned task looks like this.

1. **Confirm the plan.** Claude Tag is available to organizations on a Team plan or an Enterprise plan.
2. **Find the setup instructions.** The documentation for setting up and using Claude Tag lives on claude.com. For an overview of the product, open https://claude.com/product/tag.
3. **Go to the thread.** Once Claude Tag is set up, open the thread in the channel where the discussion is taking place.
4. **Tag Claude by its handle.** The handle is `@Claude`. The product is named Claude Tag, but the name you type in Slack is `@Claude`.
5. **State the task.** Write what you want done, as in this example message:

```
@Claude please turn the points in this thread into a checklist.
```

The last two steps are not reserved for a particular role. Every person in the channel is able to bring `@Claude` into a thread and give it an assignment, so the teammate who notices the need can make the request directly.